**Q: When all upstreams fail on the Claude apps gateway, which error does the developer actually see?**

If every upstream the gateway tries fails in a way that triggers failover, the developer gets the first of these that applies:

1. The last `429`
2. The last `401` or `403`
3. The last `404`
4. The last `501`
5. The gateway's own `502`, `all upstreams failed (N attempted)`

N counts your `upstreams` entries, skipped ones included, minus any whose `groups` list excludes the developer.

An upstream status that doesn't trigger failover is simpler: the developer receives that upstream's response. Whenever the gateway returns an upstream's response, it keeps that upstream's status code.